**How to delete the stored CA of a Claude Enterprise MCP tunnel**

*Replacing a setup-created CA. What's the delete command, and can I do it today and run setup tomorrow?*

Don't leave a gap. Deleting the stored certificate authority (CA) is irreversible, and until setup passes, nothing can renew the server certificate. Confirm that the tunnel has room for a new CA, delete, then run setup immediately.

On Helm, with your install's name in place of `mcp-tunnel` if it differs:

```bash
kubectl -n mcp-tunnel patch secret mcp-tunnel \
  -p '{"data":{"ca.crt":null,"ca.key":null,"ca-pending.crt":null,"ca-pending.key":null}}'
```

On Docker Compose, from the install's deployment directory:

```bash
sudo rm data/ca.crt data/ca.key
```